**The verification wave in the orchestration-mode example**

The verification wave is a second round of subagents in Anthropic's Python orchestration-mode example for the Claude API. It begins once the first fan-out wave has completed and reuses the same subagent path. Every verifier attempts to refute one result by re-deriving its claims from the underlying material instead of trusting them, and it is told to default to refuted when uncertain. The orchestrator, the main agent loop that requested the workflow, receives each original result along with its verdict so it can weigh the two together.